**Do all the Claude SDK helpers handle an unsupported `minimum` in a structured outputs schema the same way?**

No, Java is an exception. Most SDK helpers transform the schema: they remove unsupported constraints such as `minimum` or `maxLength`, note them in the field's description, and send Claude a simplified version.

The Claude Java SDK performs no such transformation. It has local schema validation instead, a check that `outputConfig(Class<T>)` runs on the schema derived from your class without sending any request, and that check rejects unsupported constraints. So a constraint that most helpers would move into a description is refused in Java rather than rewritten. The schema needs to stay within the JSON Schema subset that structured outputs supports.